Audit logs and usage analytics are two separate tracking tools for Claude Enterprise administrators. Audit logs record user activity, conversation events, and admin changes. Usage analytics is a dashboard that tracks adoption, usage patterns, and seat utilization. The first tool is a record of events inside the organization, and the second shows how widely and in what ways Claude is being used.